**Q: I work on the commercial side of pharma and noticed PwC listed among the companies using Claude in life sciences. What role does PwC say it plays, and how does it talk about AI?**

PwC says it pairs its own deep sector insight with Claude's agentic intelligence to reimagine how three kinds of teams operate: clinical, regulatory and commercial. On AI in general, the firm says responsible AI isn't just a technology opportunity and calls it "a trust imperative." Its statement on Anthropic's Claude for Life Science Teams page adds that the work goes beyond streamlining processes, to "elevating quality, accelerating discovery, and building systems where confidence scales alongside innovation."